**A short glossary for automating Claude Managed Agents with `ant`**

*`ant` CLI.* The command-line tool for the Claude API. A developer can type its commands at a prompt, and it also works inside scripts and automation jobs. Claude Code is one more place from which it can be used.

*`ant apply`.* A command that needs CLI version 1.30.0 or later. It reads resource descriptions from repository files, prints a plan, and creates or updates the matching API resources. It handles six kinds: agents, environments, skills, memory stores, deployments, and vaults.

*Scheduled deployment.* A Claude Managed Agents resource whose definition consists of its deployment fields. It keeps a history of its runs, and it can be paused. Since deployments are one of the six kinds above, a team can hold a scheduled deployment's definition in Git and change it through code review.

*Plan.* The list of creates and updates that `ant apply` proposes. In an interactive terminal the command waits for approval. In a script with no terminal it prints the plan and stops unless a flag says what to do:

```bash
ant apply --dry-run .   # print the plan, change nothing
ant apply --yes .       # apply without asking
```

A dry run exits 0 even when the plan is blocked, so its exit code does not show whether an apply would go through.

*Lockfile.* `claude-lock.json`, which records the ID of the resource that each file created, along with the organization and workspace. It must be committed. When an automated run's lockfile never reaches the default branch, the next run creates the new resources again, scheduled deployments included. If that first run also updated a resource, the next one refuses to apply instead.